**Fork pull requests and the Claude Code GitHub Action**

Fork pull requests on public repositories do not get a review from a Claude Code GitHub Action review workflow. GitHub withholds secrets from runs that such pull requests trigger, and the workflow authenticates with a secret such as `${{ secrets.ANTHROPIC_API_KEY }}`. As a result, on a public repository the review runs only on pull requests whose branch lives in the same repository.